The Global-MMLU table that Anthropic publishes for Claude expresses each language's score as a percentage of the same model's English score. Its intended use is comparing languages within one model, and it should not be used to rank models. Gaps smaller than about 1 percentage point fall within measurement noise. For example, Claude Opus 5.6 scores 99.2% in French and 99.1% in German, a difference too small to read as meaningful.